After a security review of an agent, a developer needs to know what to change, what is still open, and what went unexamined. For Claude Managed Agents (beta), one report answers all three: settings paired with recommended values, questions left for you because no one else can answer them, and a statement of anything left unread. Making the changes is up to you, since the review modifies nothing. That report comes from `/claude-api managed-agents-secure` in the `claude-api` skill bundled with Claude Code.